**Q: I navigate by keyboard, and I'm stuck in the text of a doc in Claude Docs. Tab just indents things. How do I get out?**

Use Escape. In a doc's text, Tab behaves as in a word processor: it indents a list item, moves to the next table cell, or moves between title and body. It doesn't leave the text.

Press Escape once. If that only closed the formatting toolbar or another pop-up, press it again. Focus moves to the doc tabs button at the start of the doc's toolbar ("doc tabs" are the doc's notebook-like sections). In a doc you can only view or comment on, with the doc tabs list shown beside the text, focus moves into that list instead. Keep pressing Escape to reach the artifact panel.